`POST /rest/api/3/project` creates a project in Jira Cloud. The jira-api skill in Anthropic's claude-tag-plugins repository lists its body fields as `key`, `name`, `projectTypeKey`, `projectTemplateKey`, `leadAccountId` and `description`, where `projectTypeKey` is `software`, `business` or `service_desk`. Two related reads describe an existing project. `GET /rest/api/3/project/{keyOrId}/statuses` gives the statuses for each issue type, and `GET /rest/api/3/project/{keyOrId}/role` gives the roles, each mapped to a URL for its members.

```
POST /rest/api/3/project
{"key","name","projectTypeKey":"software"|"business"|"service_desk","projectTemplateKey","leadAccountId","description"}
```